**Two consoles, one custom claim**

Tighter control over which Okta tokens reach the Claude API involves an edit on each side of Workload Identity Federation. On the Okta side, open the authorization server's **Claims** tab and define the claim that tokens should carry. On the Anthropic side, make the federation rule's `match` block test that claim. The rule offers a choice for the test: an expression written in Common Expression Language (CEL), supplied as `condition`, or entries in the `claims` map.